A Java service that calls `client.beta().messages().create()` with the `interleaved-thinking-2025-05-14` header may move to a Claude model that doesn't require that header. The header is then dropped and the call returns to `client.messages().create()`. Unneeded `effort-2025-11-24` and `fine-grained-tool-streaming-2025-05-14` headers are treated alike. In Go, `client.Beta.Messages.New()` turns into `client.Messages.New()`. In C#, `client.Beta.Messages.Create()` turns into `client.Messages.Create()`, and in PHP `$client->beta->messages->create()` turns into `$client->messages->create()`. The general form is `client.beta.messages.create()` to `client.messages.create()`. The `claude-api` Agent Skill makes these edits through `/claude-api migrate`.